**Debugging, testing and documenting a Claude Code plugin**

Debug mode is one of three recommended testing habits for a Claude Code plugin, and it is started with this command:

```bash
claude --debug
```

The other two habits are running hooks against sample inputs and validating configurations ahead of deployment. For documentation, a plugin should offer usage examples, document its environment variables and have a clear README. Both lists come from the best practices that all skills in Anthropic's plugin-dev plugin, the Plugin Development Toolkit, emphasize.